**I assumed the priority for the email-agent demo's bug-forwarding action was free text, so I planned to pass "high" or just "P1". Is that right?**

It isn't free text. The `forward_bugs_to_engineering` action template in the email-agent demo (anthropics/claude-agent-sdk-demos, TypeScript) restricts `priority` with a JSON schema `enum`, a fixed list of allowed values. The list has four entries, each combining a code and a word: "P0 - Critical", "P1 - High", "P2 - Medium" and "P3 - Low". Neither "high" nor a bare "P1" is on the list, so use the full string "P1 - High".

```typescript
priority: {
  type: "string",
  description: "Bug priority level",
  enum: ["P0 - Critical", "P1 - High", "P2 - Medium", "P3 - Low"]
}
```